**Watching consumption per session from your own code**

Keeping an eye on how much each session consumes is the application's job when Claude Managed Agents runs on Amazon Bedrock, where it is in beta. Every session has a `usage` field (`Usage` in the Go and C# SDKs), and your code follows that value session by session. This manual tracking is needed because the built-in feature for the purpose, session budgets, isn't offered on Amazon Bedrock.